A preference rate of 8 out of 10 times came out of a blind head-to-head evaluation in which Diode Computers' electrical engineers judged a test set of generated circuit board reference designs. Claude Opus 4.1 and Claude Sonnet 4 were two of the three models benchmarked. According to Anthropic's December 12, 2025 report, the third model wrote the designs that the engineers preferred at that rate, and it was Claude Sonnet 4.5.